**How a held-back dependency returns to its marketplace entry**

A plugin dependency in Claude Code that was limited to a version range, for example held at `2.1.0` by another plugin's `=2.1.0` requirement, can go back to following its marketplace entry. The switch takes effect at the next update, once nothing installed restricts the version. What lifts the restriction is the user uninstalling the final plugin that declared a version constraint on the dependency.